Step-function improvements, not linear gains, are what Anthropic expects in the pace of software development. Its reasoning is that agent capabilities, improvements in orchestration and better use of human experience each enable the other two, so their effects compound. The prediction is labeled "Three multipliers drive acceleration" and is one of the Trend 6 forecasts in Anthropic's 2026 Agentic Coding Trends Report.